**Q: I'm an admin of our Claude Console org. What exact commands get me an organization-level access token in my terminal?**

Use the latest `ant` CLI to sign in with the `org:admin` scope, which manages the whole organization. Open a shell that you reserve for administration, since these commands change environment variables, and run them in order:

```bash
ant profile list

unset ANTHROPIC_API_KEY

ant auth login --profile admin --admin
export ANTHROPIC_AUTH_TOKEN=$(ant auth print-credentials \
  --profile admin --access-token)
```

The first command lists your profiles and marks the active one with an asterisk. Write that name down so you can switch back afterward. The next line clears the API key variable, the login signs you in under a separate `admin` profile, and the export places the token in `ANTHROPIC_AUTH_TOKEN`.